Session costs in an agentic coding product can be driven to a large extent by work the main model handed off to other agents, called subagents. Prompts that invite such handoffs get a ready response from Claude Fable 5.2. No single amount of delegation holds everywhere, though: how much Claude Fable 5.2 delegates is shaped by your harness, meaning the agent software around the model, and by the tasks you run.